The Claude Fable family consists of Claude Fable 5.2, Claude Fable 5.1 and Claude Fable 5 in the lists for Messages API classifier refusals, which are declines issued by safety checks. Amazon Bedrock (bedrock-runtime), Claude Platform on AWS, Claude Models on Google Cloud and Microsoft Foundry (hosted on Anthropic) list all three. Amazon Bedrock stops at two, Claude Fable 5.1 and Claude Fable 5. Microsoft Foundry (hosted on Azure) has no Fable model on its list.